**Q: I set up a routine in Claude Code that publishes an artifact. Will it stop and wait for my approval when it runs on schedule?**

That depends on the artifact. Claude Code 2.1.292 changed routine runs, both scheduled ones and those started with Run now, to publish a new artifact that only you can see without asking for approval. Artifacts that request connectors or other access still ask.

The same version improved the Artifact tool's listing. Claude now sees how many published artifacts you have and can list up to 200 at once, where the earlier maximum was 50.